**From a plain-English request to form questions**

Going from an idea to a ready-to-build form in seconds is the claim made for one form-building plugin in the Claude marketplace. The method it advertises has two steps: a person describes the needed form in plain English, and the app then produces clear, well-structured questions that can be put to use immediately. This claim appears in the marketplace listing for Tally, the plugin for creating Tally forms with AI.